The `subTransaction` query in TRES Finance GraphQL has four filters for wallet, asset and direction, as listed by the tres-rollup-rules skill of the TRES Finance plugin for Claude Code:

- `belongsTo_In: [ID]` selects wallets and is an array even when there is one id.
- `asset_In: [ID]` takes asset keys, for example `["ethereum_native"]`.
- `asset_AssetClass_In: [ID]` selects by asset class.
- `balanceFactor: Float` sets direction, with `-1` for OUTFLOW and `1` for INFLOW.

The skill marks these names as verified and says to use them exactly.